**`task_budget.remaining` moves at compaction time only**

`task_budget.remaining` depends on a spent-token figure that has one trigger for updates: your client replacing the message history through compaction, such as swapping early messages for a summary. It is not decremented request by request. The server already counts what is in the messages it receives, and lowering `remaining` while resending full history under-reports the budget and makes the countdown fall faster than it should. This applies to task budgets on the Claude API, in beta under `task-budgets-2026-03-13`.